**Q: What do I do with `${CLAUDE_PLUGIN_DATA}` when porting a plugin hook to managed settings on a remote machine for Claude Desktop SSH sessions?**

That variable stands for the plugin's data folder, and your copy of the hook needs a replacement. In the hook, remove each argument that contains `${CLAUDE_PLUGIN_DATA}`. Then have the script create a folder in `$HOME` and use that folder in place of the variable or the removed argument.

One caution applies to the new folder: users can change the files in it. The hook's decision to block or allow an action in Claude Code must not rest on those files.